**Model and active goal on `claude --resume` or `--continue`**

`claude --resume` and `claude --continue` in the Claude Code CLI continue a session on the model it was using, apart from certain exception cases. The active goal is also part of the state restored when a conversation is loaded from its transcript: a goal that was still active at the moment the session ended carries over into the resumed session.

```bash
claude --continue
```